A text generator takes a prompt and returns prose. A function has defined inputs and outputs. Claude moves from the first description toward the second once an application lays out a set of operations, for example an inventory lookup, and fixes the form of what goes in and what comes out. Asked about stock, Claude then issues a structured request for the lookup and leaves the running of it to the application's code. On the Claude API, this arrangement between application and model is the tool-use contract.